**Making Claude start with the content itself**

When an answer should open with the content and no lead-in, older code often wrote the lead-in on Claude's behalf, ending the request with an assistant prefill like `Here is the requested summary:\n`. That request fails with a 400 error on Claude 4.6 and later models and Claude Mythos Preview. XML-tagged output, structured outputs and tool calling can each do the job, and stray introductions can be removed in post-processing. The direct fix is a system prompt instruction: "Respond directly without preamble. Do not start with phrases like 'Here is...', 'Based on...', etc."